A retired teacher has inherited a green sofa and now can't decide what to do with the living room walls. His daughter, meanwhile, is wondering what would look right next to navy blue at her wedding. Both wonder whether questions this ordinary are something a Claude add-on handles.

They are the very cases named for `color-palette-generator`, one of the two components in Pagespool's Color Palette Generator plugin for Claude. Its description says to use it when someone asks which colors go together or what color something should be. The examples include what goes with a green sofa, what goes with navy blue at a wedding, and what color to paint the walls or the front door. The plugin, added through "Add to Claude" on its claude.com marketplace listing, gives up to eight colors that fit together.